**Will turning off design systems wipe anything?**

*New to administering Claude Desktop on third-party (3P), and a bit nervous. People have half-finished decks built on our brand templates. If I disable those templates, do they lose their work or their styling?*

Nothing gets deleted. The templates are called design systems, and you turn them off by setting `artifactsDesignSystemsEnabled` to `false`, which requires Claude Desktop 19.9903.0 or later. Claude Desktop removes no earlier work when you do this, and a conversation keeps the design system that it already uses. A deck conversation that was using your brand therefore stays on it.

What changes is that users can no longer pick a design system for a conversation, Claude stops applying the organization's or the user's default, and **Settings > Design systems** is hidden.